**Is there a way to hook Cloudinary up to Claude?**

Yes. Cloudinary has a connector listed in the Claude marketplace at claude.com/marketplace/plugins/cloudinary-connector, under the tagline "Manage, transform and deliver your images & videos." The listing offers an "Add to Claude" action, which is how the connector gets added to Claude. It is built on Cloudinary's MCP servers, and the listing says those servers let you upload, manage, transform and analyze your media assets. The tools it names include `upload-asset`, `list-images`, `list-videos` and `search-assets`.